`BetaToolReferenceBlockParam` is the `tool_reference` block in the Claude API's beta Messages endpoint (POST `/v1/messages`). It refers to a tool by name and can be included in the `content` array of a `tool_result` block. Its fields are `type: "tool_reference"`, a `tool_name` string of 1 to 256 characters matching `^[a-zA-Z0-9_-]{1,256}$`, and an optional `cache_control`.

```json
{"type": "tool_reference", "tool_name": "get_weather"}
```